`text`, `tool_use` and `tool_result` are the block types found in a remote (cloud) session transcript from the Compliance API, which Claude Enterprise organizations use. Together they carry user prompts, assistant responses, tool calls and tool results. Thinking blocks and images are left out of every transcript. Two further cautions apply during review: the transcript does not contain every message that Claude received, and a message whose `role` is `user` is not always from a person.